**I'm reading the Canopy build plan in the riv2025-long-horizon-coding-agent-demo repo, and I think sprint completion and reports work from status categories, not individual status names. Have I got that right?**

Yes. In `prompts/canopy/BUILD_PLAN.md`, the spec for the Canopy project management app, every status belongs to one of three categories: To Do, In Progress or Done. The plan ties three behaviors to those categories. Issues in the Done category are considered resolved, sprint completion checks the Done category, and reports use categories for their calculations. The default In Review status shows the effect: it belongs to the In Progress category, so an issue in review does not count as resolved. Anthropic's repository was built for the AWS re:Invent 2025 demo and is now archived.